`Authorization: Bearer $ANTHROPIC_ENVIRONMENT_KEY` is the header that authenticates a List Work Items call in self-hosted Claude Managed Agents (beta). It carries the environment key, which this endpoint needs because it rejects the organization API key. You make the call to find the ID of the work item you intend to stop. Stop calls run from operations tooling rather than the worker host, so `ANTHROPIC_WORK_ID` isn't set for you there, and you assign the ID to it yourself.